The API never returns the values of the request headers that a telemetry destination sends to an observability platform, for example that platform's API key. As a result, when you import an `anthropic_beta_telemetry_destination` with the Anthropic Terraform provider, the headers are absent from the generated configuration, although the destination itself keeps them. Managing them in Terraform takes two arguments set in the same apply: `headers_wo` and a new `headers_wo_version`.